**Why does the Inference hooks page warn that prompts aren't being inspected yet?**

That warning appears in claude.ai when a Claude Enterprise organization has not yet saved an address for its AI security server, the server that returns allow or deny verdicts. For the same reason, **Enforce verdicts** is held off and marked **Requires endpoint**. The missing piece is an `https://` URL that receives verdict requests. It goes in the **Endpoint URL** field of the **Set up endpoint** dialog box, reached through **Configure** and saved with **Next**.